Fresh from installing a self-hosted Claude Managed Agents server, a developer at a ski-rental shop asks her new agent for today's snow report. The agent has no way to look it up, although nothing in her setup shows a mistake.

This is the default state. On a self-hosted server, `web_search` and `web_fetch`, the two tools that let agents search the web and read pages, are both off until the operator turns them on in the server's settings file and applies the change.

Once they are on, both tools work through the inference provider, which runs every search and fetch. That has a consequence she should weigh first: search queries and fetched URLs can carry text from a session to the search service that the provider uses and to the sites that the agent reads.